Warehouse software often marks progress by moving a file from an inbox folder to a "working" folder. An engineer on an inventory assistant plans the same trick for Anthropic's requests to investigate messages.

That breaks Safety Cases in Enterprise Frontier Safeguards (beta) on Claude Platform. Each new case arrives as JSON at `review-cases/<id>.json`, for example `review-cases/rvc_01Hq3Zt8KpWv5NcR2yLbXs7D.json`, and Anthropic updates it in place, such as when the case closes. If Anthropic can't find a valid file there, it doesn't write a closed one. So the file must never be moved or edited, and it must not be deleted while `status.type` is `open`.

Progress belongs in the team's own tracker, keyed by the `rvc_` ID. That one ID names the case file, names the response file under `review-responses/`, and identifies the case in the Safety Cases API.